**The `from_shared` block**

`from_shared` is the block type that pulls registered content into a document in `differentiation.json`, the baseline file of Anthropic's k12-lesson-differentiation skill. Anything appearing in more than one document is registered once in the `shared` block under a key Claude chooses. That includes the standard, the task set, the exit ticket, vocabulary, sentence supports and misconceptions. Each document then refers to it by key:

```
{"type": "from_shared", "key": …}
```

Because the content exists once, the teacher plan and the tiers cannot drift apart.